On Tuesday morning, a developer removes an unneeded host from the network settings of a long-running data-migration agent. An hour later, a job that began on Monday night is still contacting that host, although the saved configuration looks correct.

This can happen in Claude Managed Agents (beta). An environment holds the sandbox's network limits, such as `limited` networking and its `allowed_hosts` list. A session that is already running can keep the old limits until it ends, so editing the environment does not guarantee that work in progress is covered.

After tightening an environment, the developer takes two further steps: start new sessions, and stop the ones that were already running. For the migration team, that means stopping Monday's session and beginning a fresh one on the tightened environment, then doing the same for every other session that predates the change.